# What an IP allowlist entry can contain

The IP allowlist, in beta for Claude Platform and Claude Enterprise organizations, is a list of trusted addresses. Anthropic compares the public IP address of each covered request with the list and denies requests from outside it.

An entry is either a single address or a CIDR range, which is an address followed by a prefix length that describes a block of addresses. Both IPv4 and IPv6 are accepted.

| Kind of entry | Example |
|---|---|
| Single address | `203.0.113.5` |
| IPv4 range | `203.0.113.0/24` |
| IPv6 range | `2001:db8::/32` |

Ranges have a maximum breadth. An IPv4 range can be no broader than `/8`, and an IPv6 range no broader than `/32`. The whole list has room for up to 1,000 entries.

Only public addresses belong on the list. The address that matters is the one your traffic uses as it leaves your network, so a private range such as `10.0.0.0/8` is the wrong thing to enter, even if your servers use it internally.

Shared proxies need thought before you add them. Once a shared proxy's address is allowed, an attacker who holds a leaked API key or a stolen sign-in could potentially use it by connecting through that proxy.

To enter values, use **Add entry** in the Claude Console or **Add IP range** in claude.ai. The field takes a comma-separated set of addresses or ranges. Press Enter to add them, then click **Save** and confirm.